# Configuration review: tool restrictions for Claude Desktop on 3P

A pull request proposes these changes to the Claude Desktop on 3P configuration, aimed at Code sessions:

| Key | Proposed content |
| - | - |
| `disabledBuiltinTools` | WebSearch, plus a `Read(…)` rule for a build directory |
| `builtinToolPolicy` | One whole tool set to `"ask"`, plus the rule `Bash(curl *)` |
| `mcpToolTimeoutSec` | A per-call timeout for MCP tools |

**Comment on WebSearch.** This deployment uses Amazon Bedrock, which doesn't support WebSearch. Tools that the provider lacks are removed automatically on top of whatever we list, so the tool is absent from Code sessions already. In general, listed tools are removed from Code sessions, except a web tool configured for removal only outside Code.

**Comment on the `Read(…)` rule.** The description says the directory becomes unreadable, which overstates the effect. The rule governs Claude's file tools and reaches shell commands only partly. Please reword.

**Comment on `builtinToolPolicy`.** The two entries are delivered differently. Claude Desktop passes configuration to a Code session either directly, as always-applied keys, or as managed policy. The `"ask"` setting on a whole tool is always applied and makes every call need approval. `Bash(curl *)` is scoped to arguments, so it goes out as managed policy instead. The description should distinguish them.

**Comment on the timeout.** Approved. `mcpToolTimeoutSec` extends to Code sessions and outranks a `MCP_TOOL_TIMEOUT` that a user has set, so developers who set that variable should be told that the organization's value will be used.